`bedrock-runtime` is the Amazon Bedrock endpoint for the `InvokeModel` and `Converse` APIs, and some Claude models are served there and nowhere else on Bedrock. Claude Fable 5.2 and Claude Mythos 5.2 are examples: neither is available on `bedrock-mantle`, the endpoint where Claude in Amazon Bedrock offers the Messages API. Absence from the `bedrock-mantle` model list is thus a reason to check the `bedrock-runtime` models. The AWS documentation page "Endpoint availability by models" shows which endpoint serves each model.